**How long before a webhook reports a bucket problem?**

A day or more can pass between a change in a customer-owned storage bucket and the matching event from Claude API organization webhooks (beta), since Anthropic runs its check only once per day. After a failing check, expect the notice in roughly 15 minutes, with no resend as the failure continues; that event is `external_storage.failed`. Once a later daily check succeeds, notice normally follows within minutes, as `external_storage.recovered`.